# Checklist: keeping MCP skills off past January 21, 2027

**Who this is for:** administrators of Claude Team and Enterprise organizations whose members sign in to Claude Code with `/login`.

**What changes:** MCP skills, the skills that MCP servers provide to Claude Code, become enabled by default for these members on January 21, 2027. Organizations that have a compliance setting such as HIPAA, zero data retention, or customer-managed encryption keys keep the off default.

To opt out, finish both of the first two items before January 21. One covers claude.ai connectors and the other covers every other server.

- [ ] **Connectors.** An Owner opens **Organization settings > Connectors** and selects **Keep disabled** for **Skills over MCP**. When the Owner sees no **Keep disabled** button, connector skills don't change on January 21.
- [ ] **Other servers, including plugin servers.** Set `disableDirectMcpSkills` to `true` in a managed settings source that you already use.
- [ ] **Know the reach of that key.** When you deliver it through a managed settings file or MDM policy, it also turns off these servers' skills for other sign-ins, such as API keys.
- [ ] **Recheck later.** Turning on the **Plugins and skills** setting after January 21 can switch on **Skills over MCP** as well. If you make that change, confirm that **Skills over MCP** is still off.

**If you skip the second item:** with `disableDirectMcpSkills` unset, skills from non-connector servers turn on in terminal sessions, VS Code sessions, and local Desktop app sessions that run Claude Code v2.1.347 or later. Selecting **Keep disabled** addresses connectors only, which is why both settings are required.